A client can receive a 429 from the Compliance API while the parent organization's shared budget of 600 requests per minute still has room, and that refused call can still draw down the shared budget by one. This happens on Security posture, which applies a second, lower limit per parent organization to requests the shared limit has already admitted. Every admitted call to that endpoint is therefore counted twice, once under each limit.